Five skills divide up government contracting tasks in one Claude marketplace plugin. Pursuit decisions go to `govtribe-capture-workflows`, evidence-backed study of a single subject goes to `govtribe-deep-dive`, and market sizing and forecasts go to `govtribe-market-intelligence`. Labor rates and pricing models belong to `govtribe-pricing-data`, while compliance checklists and draft responses to solicitations belong to `govtribe-proposal-workflows`. Together these skills make up the listed contents of the GovTribe plugin on claude.com.